Multistep deep research and a brief follow-up question are different workloads, and they don't have to use the same setting on Claude Fable 5.2. Turning thinking off for the smaller job isn't possible, because the adaptive thinking of `claude-fable-5-2` can't be disabled. What a developer can do is pick a level per workload with the effort parameter, which is the control for how deep the thinking goes, for latency and for cost.